Several teams at a car-rental company can attach tool servers to a shared fleet-management agent, and the platform owner has been writing a script to catch unapproved ones. Claude Managed Agents (beta) already performs such a check in a cloud environment with `limited` networking. While `allow_mcp_servers` is off, which is its default, a check at session creation rejects the request if an MCP server's host is not listed in the environment's `allowed_hosts`.

Swapping servers in later does not get around it. The same check runs when a session update changes `mcp_servers` (Java, PHP: `mcpServers`; C#: `McpServers`; Go: `MCPServers`).

To approve a server, the owner adds its host to `allowed_hosts`, only for servers the company operates or trusts. Each listed host also becomes reachable by code in the sandbox.